**Faster `/compact`, auto-compact and `/rewind`**

`/compact`, auto-compact and `/rewind` each write a summary in Claude Code. Version 2.1.341, released December 9, 2026, changed all three to write that summary directly, with no draft written first. The change was listed as an improvement to compaction speed.